**If estate-and-tax-brief finds a wrong beneficiary, it can go ahead and fix it once I approve, can't it?**

No. The estate-and-tax-brief skill in Anthropic's Claude for Financial Advisors plugin says it never changes a beneficiary. It also says it never retitles an account, drafts trust language or gives legal advice. A beneficiary gap appears in the brief as a flag, one of the prioritized issues found by comparing the estate plan with the accounts. The only write the skill makes is to create follow-up tasks in the CRM from flags you have approved, and that step is optional. Your approval therefore gets the issue tracked as a CRM task; it does not alter the account.